**Can I rename `coordinate` to separate `x` and `y` inputs?**

My automation library takes `x` and `y`. I figured I'd write the input schema for Claude's computer use tool to match, as I do with my custom tools.

**Answer:** You can't, because there's no schema for you to write. Computer use is a schema-less tool: the schema is built into Claude's model and can't be modified. The declaration in `tools` needs only the type:

```json
{"type": "computer_toolset_20260801"}
```

Inputs arrive in the built-in shape, such as `"coordinate": [500, 400]`, and your handler converts them. In Python that's `x, y = coordinate`. What you can adjust on the entry is per-member settings through `configs`, for example `"zoom": { "enabled": false }` to withhold the `zoom` member when your environment doesn't implement it.